# Questions about firing events in Claude Code mod tests

In a test run with `claude plugin test`, `$` fires events through the mod's hooks, and stubs registered with `on` answer for Claude Code.

**Why do my module-level variables still hold their initial values?**
Every test gets a freshly loaded module with no hooks called, and `session.start` isn't fired automatically. Fire it yourself before exercising a hook that depends on it.

**What does firing it take?**
One stub answers the event after your hook calls `next(e)`, and another answers `$.command.register` if your hook calls it:

```typescript
on('session.start', () => ({ cwd: '/work' }))
on('command.register', () => ({ value: undefined }))
await $.session.start({ surface: 'terminal', isInteractive: true, cwd: '/work' })
```

**How do I fake a streamed model reply?**
Write the `turn.step` stub as an async generator. Yields are the streamed pieces, and the return value is the whole request's result:

```typescript
on('turn.step', async function* ($, e) {
  yield { kind: 'text', index: 0, text: 'ok' }
  return { turnId: e.turnId, index: e.index, answer: 'ok', toolUses: [], stopReason: 'end_turn', usage: null }
})
```

**Where do I find that result?**
It comes at the end of the stream, as the stub's object after your `turn.step` hook has had the opportunity to alter it:

```typescript
const stream = $.turn.step({ turnId: 't', index: 0, model: 'claude-test', messageCount: 1 })
let step = await stream.next()
while (step.done !== true) step = await stream.next()
const result = step.value
```

**Why doesn't my `ui.render` stub answer `next(e)` for the band?**
On Claude Code v2.1.323 or later, a stub for the band needs your mod's name as the second argument:

```typescript
on('ui.render', { plugin: 'my-mod' }, () => ({ type: 'Text', props: {}, children: ['drawn by Claude Code'] }))
```

The stub returns the element as plain data. If your hook returned `next(e)` and the site can draw the element, `ui.find({ type: 'Text' })` returns it.